**How does Claude Duet handle sign-ins, and can I see what it's doing on a site?**

You can watch the browser that Claude Duet, Anthropic's proactive work agent, uses, take over at any time, and hand it back after a step like signing or paying for something. When the research preview first opened, users couldn't see it navigating, so a task like signing in may have stalled. In eligible countries, Claude Duet can sign in with logins you've saved in 1Password. Its browser and secure form are designed not to see your credentials. Anthropic said in December 2026 that it planned to add a built-in password manager soon.